**Resuming saved chats: can stored assistant turns be sent back untouched?** We keep months of Claude replies, many with citations and fetched pages. I was told we'd need to scrub them for API version `2026-10-21`.

Those two parts need no scrubbing. Citations on `text` blocks in `assistant` messages are still accepted under Claude API version `2026-10-21`, so cited replies can go back as stored. A document nested inside another block, such as a web fetch tool result that Claude returned, is accepted too. Look instead for a `document` block sitting directly in an `assistant` message. That returns a 400 error, and the document has to move to a `user` message. Also avoid copying cited `text` blocks into a `user` message, where a non-empty `citations` array returns a 400 error.